Transcripts of city council meetings pile up at a civic-data startup. Usually an analyst asks about one meeting, but now and then she wants several hundred compared. The developer flipped the setting that lets the agent farm out big jobs and considered the work finished.

One piece is missing. In Claude Managed Agents (beta), enabling `workflows` gives the agent the ability to start workflow runs, which handle work with many pieces. A line in the agent's `system` prompt is what tells it when to use that ability, and the setting should never be turned on without one.

The line needs a condition. "Always start a workflow run" is the wrong form, because each agent in a run consumes tokens. A better line for this product:

```text
Start a workflow run only when asked to process hundreds of
transcripts. Answer questions about one meeting yourself.
```